"Model Context Protocol" (MCP) is a section of the Claude Academy course Claude with Amazon Bedrock. Its lessons are Introducing MCP, MCP clients, Project setup, Defining tools with MCP, The server inspector, Implementing a client, Defining resources, Accessing resources, Defining prompts, Prompts in the client and MCP review. The quiz on Model Context Protocol follows the review lesson.